**Q: Our Claude agent returned a 400 error after we swapped its system prompt mid-run. I expected a slightly bigger bill, not a failure. What happened?**

One possible cause is the prefix check, which some Claude models run. On those models, a request that edits the system prompt or `tools` can get a 400 error, not just a prompt cache miss. Waiting for a natural break isn't a reliable fix: the error can occur even on the first request after a compaction.

Leave the system prompt and `tools` as they were and send the change in `messages`, where your platform supports it. New instructions go in a mid-conversation system message (check model support), and a new tool goes in through the add, remove, or turn off tools feature, which is in beta.